Content that even an organization's primary owner has not seen can be read through the Compliance API by a key with the right scope. The access spans all chats, files, projects and session transcripts, across all organizations under the key's coverage. For this reason, Compliance Access Keys belong in a secrets manager, protected like production database credentials. The scope that grants this read access is `read:compliance_user_data`.